**Q: How is the ±28% confidence band in the cash-flow-snapshot example derived?**

It comes from how much customers' payment timing has varied in the past. The worked example of the cash-flow-snapshot skill in Anthropic's Small Business plugin calculates `band_pct` as the weighted average standard deviation of payment lag divided by the weighted average mean lag, where payment lag is the number of days a customer pays after the due date. With the sample data, the weighted average standard deviation is 3.6 days and the weighted average mean lag is 12.7 days:

```
band_pct = 3.6 / 12.7 = 28.3%
```

The example's summary reports this as a band of ±28%, based on historical payment variance across 3 customers. The 28% figure belongs to those sample customers.